**Filtering on chat and session tags without writing the URL**

A hand-written URL filters on a chat or session tag like this:

```
tags[claude_apps][cost_code][]=CC-4410
```

The SDK and the `ant` CLI build that form for Claude Platform's Usage and Cost Analytics API from a nested structure: an outer name, then the tag key, then its values. Java and PHP spell the outer name `claudeApps`, C# and Go spell it `ClaudeApps`, and elsewhere it is `claude_apps`. The whole structure goes in `tags`, which C# and Go call `Tags` and the CLI takes as `--tags`. The feature is in beta under `analytics-usage-cost-2026-08-24`.